After a season of daily use, a vineyard manager's chat with a crop-planning assistant contains three separate summaries in its stored history. The developer, building a debug view, wants to know which one the model is working from.

Several summaries are normal. With threshold compaction, enabled on the Messages API by the `compact_20260112` edit and the beta header `compact-2026-01-12`, a long-running conversation might be compacted multiple times, and each time a `compaction` block appears at the start of an assistant response. The last `compaction` block is the one that reflects the final state of the prompt. Its summary replaces the content before it.

The debug view should therefore highlight the most recent block and the messages after it. A block whose `content` is `null` is an exception: no summary was generated, and the API ignores that block.